The `mcp-tunnel` Secret keeps the tunnel ID between runs of the setup component, the part of the Anthropic Helm chart that provisions an MCP tunnel through Workload Identity Federation. When the component runs again, during an upgrade or a tunnel token rotation, it reuses the stored ID and never creates a second tunnel. This holds for chart version 2.1.0 with programmatic access; MCP tunnels on Claude Platform are in research preview.